**What threads start with in the new version of Claude projects (beta)**

In the new version of Claude projects, which is in beta, Claude breaks work into parallel threads. Every thread starts with the project's instructions. Cloud threads get more than that: they also start with the project's files, repositories, and memory. Context is the part of the project that collects files, both the ones the user adds and the ones Claude produces.